**Diverse document types in a production Claude summarization system**

Handling diverse document types is a deployment consideration for legal summarization on the Claude API. A prototype may extract text from PDFs only, for example with the Python library `pypdf`. Production input can be more varied, with PDFs, Word documents and text files as examples of the formats that might arrive. The data extraction pipeline, which prepares documents as text for Claude, has to be able to convert all of the file formats that the team expects to receive.